A project, in the context of Claude Code cloud sessions, has Claude start many cloud sessions for one body of work and keep track of them. Projects come with a GitHub requirement: threads in a project need the Claude GitHub App installed on every repository they clone. The requirement holds no matter how GitHub was connected, so a user who connected with `/web-setup` must still have the app installed on those repositories.